`ANTHROPIC_API_KEY` wins over an access token when both are set: the SDK and the `ant` CLI send the API key. That precedence matters for Admin API sensitive actions, the requests in a Claude Console organization that can change access, weaken protections or move data, because API keys can't perform them by default. Clear the variable before sending such a request with an access token:

```bash
unset ANTHROPIC_API_KEY
```

If it stays set, the request can come back as a 403 with `api_key_sensitive_actions_disabled` in `error.details.error_code`.